After a user signs in again to a project tracker, Kenji's backend receives a fresh OAuth access token. His research agent reaches that tracker through an MCP server, and the saved token must be swapped out. He also wonders if he can point the same entry at a new server address.

The Claude API's beta Update a Credential endpoint (`POST /v1/vaults/{vault_id}/credentials/{credential_id}`) handles the token swap. For an MCP OAuth credential stored in a vault, `auth.type` is `"mcp_oauth"`, and the update can replace `access_token`, `expires_at` and the `refresh` configuration. The access token must be 1 to 8192 characters with no control characters.

```json
{
  "auth": {
    "type": "mcp_oauth",
    "access_token": "new-access-token",
    "expires_at": "2027-01-15T10:00:00Z"
  }
}
```

Sending `expires_at` matters, since a new token otherwise keeps the old expiry. The address can't be edited: `mcp_server_url` is immutable.